**Q: I always figured skilled AI users are the ones who hand off a whole job with one short message. Does Anthropic's research back that up?**

It points the other way. Anthropic's AI Fluency Index, published in February 2026 and based on Claude.ai conversations, found that the most common expression of AI fluency was augmentative. That term means treating AI as a thought partner rather than delegating the work entirely.

Conversations of that kind exhibited more than double the number of AI fluency behaviors seen in quick, back-and-forth chats. The behaviors counted were 11 observable ones, among them refining earlier responses, providing examples and identifying missing context. Anthropic noted that the finding was in line with its Economic Index.